`prompt-audit` is the subcommand of the `/claude-api` skill that examines the text of a Claude prompt. It carries pattern tables and a keep list, and together these serve as the reference for spotting three kinds of problem instruction: dated ones, repeated ones, and ones that contradict each other. During latency work on a Claude API application, `prompt-audit` comes in where the prompt text itself is the lever, meaning the thing to change in order to shorten the wait.